Which directory you stand in matters during a Docker Compose restore of self-hosted Claude Managed Agents. Most of the work happens in the old release's Compose directory, where `docker compose up -d --wait postgres` starts the database with nothing else running. One earlier step can happen elsewhere: shutting the stack down takes place wherever it was last started, which is the old directory if a redeploy failed. That shutdown command is `docker compose down`.